**Q: I disabled agent teams in Claude Code, but Claude is still giving its subagents names. Did the change fail?**

A name alone doesn't mean it failed. After you turn off the experimental agent teams feature by setting `CLAUDE_CODE_EXPERIMENTAL_AGENT_TEAMS` to `0`, Claude may still name subagents. What changes is how they launch: with agent teams enabled, a subagent that Claude names in the lead's session starts as a teammate, and with the feature off it starts as a subagent.

The name stays useful, because it keeps working as an address for `SendMessage`, which agents use to send messages to one another. Claude also receives each subagent's result when that subagent completes.